Lessons on chunking text, text embeddings, BM25 lexical search, a multi-index pipeline, reranking results and contextual retrieval sit together in one part of Claude Academy's "Claude with Google Cloud's Vertex AI" course. That part also introduces the topic, walks through the full flow and then implements it, before a 6-minute quiz numbered 5 of 9. It is the Retrieval Augmented Generation module, abbreviated RAG in several lesson titles, and the Extended thinking lesson comes right after its quiz.